**Q: I'm new to job shops. What problem is the customer-inquiry-intake skill in Claude for Manufacturing actually trying to solve?**

It targets the first task an estimator faces with any RFQ (request for quotation). The skill describes an RFQ as a customer asking "what would this cost, and when could I have it?"

According to the skill, make-to-order manufacturing has no standard format for these requests. The estimator's first job is therefore always the same: extract the specs, quantities, dates and terms into a consistent shape, and work out what is missing. The skill characterizes that extraction as mechanical and high-volume, and says it is currently done by the most expensive person in the department.